**Which headers does Rotate Tunnel Token accept?**

*I'm writing a thin HTTP wrapper around the Claude API's tunnel token rotation call. Which `anthropic-*` headers should it support, and which are mandatory?*

Three of them apply to `POST /v1/tunnels/{tunnel_id}/rotate_token`, the endpoint that replaces a tunnel's connector token:

- `anthropic-beta` must carry `mcp-tunnels-2026-06-22`. The Tunnels API is in research preview and requires this value.
- `anthropic-version` is an optional string, for example `2026-10-21`.
- `anthropic-workspace-id` is an optional string.

A sensible wrapper always sends `anthropic-beta: mcp-tunnels-2026-06-22` and lets callers supply the other two when they want them. As a research preview, the Tunnels API may change without a deprecation period, so expect to revisit the wrapper.